Priya runs IT for a 300-person architecture firm. She wants everyone to use Claude Desktop with the firm's own inference provider, the service that answers model requests. Her options so far look like pushing a device management (MDM) profile to every laptop or keeping a bootstrap server running to hand out settings, and her two-person team has time for neither.

The Enterprise Admin Console removes both jobs. It is a way to manage a Claude Desktop 3P configuration, the setup in which Claude Desktop sends its model requests to the organization's provider, from one central place. Anthropic hosts the configuration, and Priya edits it in a browser. She gets access by asking the firm's Anthropic representative. One limit matters for her planning: the console alone doesn't keep a device on the firm's settings, so she adds any device, network, and provider controls she wants separately.